# Reading an advisor request field by field

The fragment below shows only the model-related fields of a Messages API request on the Claude API that uses the beta advisor tool, which needs the `advisor-tool-2026-03-01` beta header. The tool lets an executor model consult an advisor model for guidance mid-generation.

```json
{
  "model": "claude-haiku-4-5-20251001",
  "tools": [
    {"type": "advisor_20260301", "model": "claude-opus-5-5"}
  ]
}
```

**Top-level `model`.** This is the executor, Claude Haiku 4.5. It determines which advisors are valid, and Haiku 4.5 accepts 17:

- Claude Haiku 5.5
- Claude Sonnet 4.6, 5, 5.5 and 5.6
- Claude Opus 4.6, 4.7, 4.8, 5, 5.5 and 5.6
- Claude Fable 5, 5.1 and 5.2
- Claude Mythos 5, 5.1 and 5.2

**`type`.** Adding a tool of type `advisor_20260301` to `tools` is how a Messages API request gains an advisor. This tool also takes `max_uses`, `max_tokens` and caching options. Claude Managed Agents, the other API with advisor support, offers none of them.

**Inner `model`.** Here the advisor is Claude Opus 5.5. Changing the value to `claude-opus-5-6` keeps the pair valid, since Claude Opus 5.6 and Opus 5.5 can advise the same executors, but it adds a condition. Opus 5.6 is a Covered Model, meaning that it requires 30-day data retention unless the organization qualifies to use Covered Models with zero data retention. When the organization or workspace falls short of that requirement, the request fails, even though the Covered Model is only the advisor. Opus 5.5 is not a Covered Model, which makes it the advisor to choose when the requirement for Opus 5.6 can't be met.